**Do built-in tools, MCP tools and my own tools each get a separate field on an agent?**

No, all three kinds share one field. A Claude Managed Agents agent has an optional `tools` array, passed to `agents.create()`, with a maximum of 256 entries. It covers pre-built Claude Agent tools (`agent_toolset_20260401`), MCP tools (`mcp_toolset`) and custom client-side tools. The MCP server connections themselves are listed in a different field, `mcp_servers`. This TypeScript SDK example adds the pre-built toolset to an agent:

```ts
const agent = await client.beta.agents.create({
  name: "Coding Assistant",
  model: "claude-opus-5-6",
  tools: [
    {
      type: "agent_toolset_20260401",
      default_config: { permission_policy: { type: "auto" } },
    },
  ],
});
```